Bash sandboxing in Claude Code, which puts operating system limits on Claude's shell commands, is not a security boundary. Anyone who is able to choose which commands Claude runs can get past it, and a malicious repository is one example of how someone could gain that influence. One route around the limits is to get Claude to rerun a command outside the sandbox. If the goal is to restrict what Claude Code itself can reach, run Claude Code in a container or a virtual machine.